The advisor model in Claude Managed Agents (beta), which the primary thread consults for guidance, must meet a minimum capability level. The agent's own model must not be more capable than it, though equally capable models can pair. Valid pairings follow the advisor tool's model compatibility table. An invalid pairing is rejected with a 400 validation error when the agent is saved and again when a session is created. A further check runs as each consultation starts: if the pairing is no longer valid, that consultation fails and the session continues. Amazon Bedrock has no advisor models.